# Review comments on an OAuth app's URL list

A teammate proposed these values for a Linked billing app, which bills Claude API usage to customers who link their organizations. Linked billing belongs to Claude Platform OAuth, which is in beta. The team buys prepaid credits and has no proven domains yet, so publishing includes **Prove your domain**, where a DNS TXT record shows control of the app's domain.

```
Homepage:      https://app.example.com
Redirect URI:  https://auth.example.com/callback
Redirect URI:  http://localhost:3000/callback
```

**Homepage.** The app's domain comes from this line. A domain is the hostname with any leading `www.` dropped, so this value gives `app.example.com`, while `https://www.example.com` would give `example.com`. Proof extends to the domain itself and to its subdomains, and it doesn't lapse.

**First redirect URI: blocking.** `auth.example.com` is a sibling of `app.example.com`, and a homepage on one sibling doesn't cover the other. Move the homepage to `example.com`, which covers both hostnames.

**Second redirect URI: fine.** URIs on `localhost`, `127.0.0.1`, or `[::1]` are local. They needn't sit on the homepage's domain, and the Claude Console leaves them out of its domain check. Settle the value before launch, though: editing a local redirect URI on a live app still triggers a review.

**Follow-up question: does the homepage rule always apply?** No. If the organization had already proven domains that cover the homepage and each non-local redirect URI, publishing would skip **Prove your domain**, and the redirect URIs could be outside the homepage's domain. An organization with invoiced billing proves no domain, and the redirect URI rule doesn't apply to it.